**About 10 minutes for a `passthrough` update to apply**

After you change a user profile's access type in Claude Platform linked billing (beta), allow about 10 minutes before expecting Claude API requests to reflect it. The update matters when Anthropic has limited your organization to billing customers and the profile being billed holds some value other than the following:

```json
"access_type": "passthrough"
```

Setting that value on the profile is the fix for the third cause of the error `403 linked_billing_required`.